# Timeline of a Zoom Device Authorization

Device Authorization, or Device Flow, is the Zoom OAuth flow for devices without browsers, such as Meeting SDK apps. The sequence below is the one laid out by the zoom-oauth skill in the partner-built Zoom plugin (anthropics/knowledge-work-plugins).

**Beforehand.** The developer enables "Use App on Device" under Features > Embed > Enable Meeting SDK.

**At the start.** The device requests a device code, authenticating with the Base64-encoded client ID and secret:

```bash
POST https://zoom.us/oauth/devicecode?client_id={CLIENT_ID}

Headers:
Authorization: Basic {Base64(ClientID:ClientSecret)}
```

The reply contains `device_code`, `user_code`, `verification_uri` (`https://zoom.us/oauth_device`), `verification_uri_complete`, an `expires_in` of 900 seconds and an `interval` of 5 seconds.

**Next.** The app directs the user in one of two ways. It can point to `verification_uri` and display `user_code` for the user to type, or it can point to `verification_uri_complete`, where the code is prefilled. The user signs in and allows the app.

**Every 5 seconds.** The device polls the token endpoint until the user authorizes:

```bash
POST https://zoom.us/oauth/token?grant_type=urn:ietf:params:oauth:grant-type:device_code&device_code={DEVICE_CODE}

Headers:
Authorization: Basic {Base64(ClientID:ClientSecret)}
```

While the user has not yet authorized, the answer is `authorization_pending` and polling continues at the interval. A `slow_down` answer means the device is polling too fast, so it adds 5 seconds to the interval.

**When the user approves.** The poll returns an access token and a refresh token, which the app stores.

**If the user refuses.** Zoom returns `access_denied`. The app handles the denial and does not retry.

**After 15 minutes without approval.** The device code has expired and the answer is `expired_token`. The flow restarts from the device code request.